**Where to find terms for skills and servers**

Apache 2.0 is the license covering analysis skills such as Single-Cell RNA QC and Nextflow Pipelines. For an MCP server integration, such as the one from BioRender or Owkin, the terms are found in that server's own documentation, since each server is provided by its author. This split applies to Anthropic's Bio-Research plugin for life science researchers.